**Deciding which news to paste into the prompt**

A newsletter tool for amateur astronomers drafts a monthly roundup with Claude Opus 5.6. The developer notices two dates on the model's specifications and is unsure which one tells her what the model can be trusted to know.

The one to use is the reliable knowledge cutoff, defined as the date through which a model's knowledge is most extensive and reliable. The training data cutoff is listed separately. For Claude Opus 5.6 the choice is easy, because both are October 2026.

The release date, December 21, 2026, is not a knowledge date and falls after both cutoffs. A discovery announced in November 2026 is therefore past the cutoff even though it predates the release. For anything after October 2026, her tool should include the article text in the request, and the 1M-token context window of `claude-opus-5-6` leaves room for it.